A solo developer is using Claude Code to add a Claude-powered chat feature to a recipe app. Before starting, she plans to hunt down a reusable package of guidance about Anthropic's API and install it by hand. That step is unnecessary, because the open-source Claude API skill comes bundled with Claude Code.

A skill here means an Agent Skill: a package of instructions, metadata and optional resources that Claude uses automatically when relevant to the request. The Claude API skill ships with Claude Code, unlike Anthropic's pre-built document Skills for PowerPoint, Excel, Word and PDF, which Claude Code does not offer. The complete list of built-in commands and Skills shipped with Claude Code is at https://code.claude.com/docs/en/commands. Guidance specific to the recipe app can go in a custom Skill under `.claude/skills/`.